Claude Opus 5.5 costs twice as much as Claude Sonnet 5.5 on every token type, including cache reads, yet that premium can largely disappear per task. A more capable model may finish a task with less work. On Anthropic's SWE-bench Pro subset, whose scores are not comparable to the public leaderboard, Opus 5.5 at `low` effort (effort being a setting that trades cost for intelligence) came to about 7% more per solved task than Sonnet 5.5 at its default. The two solved about the same share of tasks, inside run-to-run noise.